**Three ledgers for Claude's thinking tokens**

Every thinking token on the Claude API, meaning a token of reasoning that Claude produces before it answers, can be entered in three ledgers: the `max_tokens` limit, the context window and the bill. The entry depends on when the thinking was produced. One turn can span several requests, as in a tool loop.

| Origin of the thinking | `max_tokens` | Context window | Bill |
| --- | --- | --- | --- |
| This request | Counts | Uses it | Output |
| A previous request in the same turn | Doesn't count | Uses it | Input |
| A previous turn, model keeps it | Doesn't count | Uses it | Input |
| A previous turn, model strips it | Doesn't count | Doesn't use it | None |

Only fresh thinking draws on `max_tokens`, and only stripped thinking is free.

The size of a kept block is the size of the complete reasoning, whatever the block shows. A block whose `thinking` text is empty still counts in full. In one measured case on Claude Opus 5.5, a first request used 64 input tokens and returned 505 output tokens, of which 163 were hidden thinking. The follow-up request came to 583 input tokens, more than the 569 that the first input and the entire output add up to.

The window ledger is enforced during generation. A request whose input plus `max_tokens` is larger than the context window is accepted, and if generation then reaches the limit, it ends with the `stop_reason` `model_context_window_exceeded`. Token counting gives the size of a conversation before it is sent.